**Q: How long should a Slack message be, and how do I keep it easy to scan?**

The slack-messaging skill in the partner-built Slack plugin (anthropics/knowledge-work-plugins repository) advises aiming for 1-3 short paragraphs. If the message is long, it suggests considering a Canvas, Slack's formatted document, instead. Three further guidelines address readability. Separate distinct thoughts with blank lines, since walls of text are hard to read. Turn anything with 3+ items into a bulleted list rather than a run-on sentence. Bold the names, dates, deadlines and action items so they stand out when someone scans, using the single-asterisk `*bold*` form of mrkdwn, Slack's markup syntax.